A developer is building a recipe app for home cooks in Mexico, Italy and Indonesia. Before writing any code, she goes looking for a special "international" edition of Claude, assuming that the ordinary models only handle English well.

No such selection step is needed. Multilingual support, meaning Claude's ability to read and write languages other than English, is available on every Claude model. She can use Claude Opus 5.6 (`claude-opus-5-6`), Claude Sonnet 5.6 (`claude-sonnet-5-6`), Claude Haiku 5.5 (`claude-haiku-5-5`) or another model without losing access to Spanish, Italian or Indonesian.

Availability does not mean identical results everywhere, because performance varies by language. Her practical path is to pick a model by balancing multilingual quality against cost and latency, name the desired output language in the system prompt, and test with the three languages that her cooks actually use.